# Threat model: a customer-held EFS bucket on Amazon S3

This analysis covers the bucket, KMS key and roles created by Anthropic's CloudFormation template for Enterprise Frontier Safeguards (EFS) on Claude Platform.

**Threat 1: a powerful insider.** The bucket's key is `SYMMETRIC_DEFAULT` with `ENCRYPT_DECRYPT` usage and rotation enabled. Its policy has two grants: `kms:*` for the account root, and `kms:GenerateDataKey` for `s3.amazonaws.com`, restricted to this account and bucket, so that S3 Inventory can encrypt its reports. Whoever can create IAM roles in the account, or holds wide S3 and KMS rights, can read transcripts, review files and file metadata, delete files and cut off Anthropic's access. *Control:* weigh this before sharing the account.

**Threat 2: roles scoped too widely.** Suppose the bucket is for one customer of a company that offers Claude to its own customers. If `UserProfileId` stays at its empty default, the roles accept Anthropic's calls for the entire organization in `OrganizationId`, potentially covering that company's other customers. *Control:* never deploy such a bucket without the customer's ID (pattern `^(uprof_[A-Za-z0-9_]{1,58})?$`).

**Threat 3: altered review responses.** Responses are the customer's answers, stored under `review-responses/`. *Control:* Anthropic's roles may read them, but none can write, change or delete them. The opposite failure is a response Anthropic cannot open, which happens when it is encrypted under a different KMS key; writers must use the bucket's default encryption.

**Threat 4: unrecorded deletes.** *Control:* enable CloudTrail data events for the bucket. Each delete by a role is logged with the role and its source identity. *Gap:* lifecycle expiry is absent from those events. *Expected activity:* "Test setup" and later checks create and delete small objects under `verify/`, `safeguards-data/verify/` or `transcripts/test-setup/`, and some of their role attempts are refused by design.